After adding a new extension for Claude, a graduate student working on his thesis sees his Mac display a security prompt before anything has happened to his chapter. He wants to know why the prompt appeared and whether something has gone wrong.

The prompt is expected. The extension he added, Word (By Anthropic), controls Microsoft Word through AppleScript automation, the macOS mechanism it relies on to operate the application. Before it accesses Word, it requires the user's explicit permission, and that permission is requested through macOS security prompts.

So the order of events is fixed: the student grants permission at the macOS prompt first, and the extension reaches Microsoft Word after that. The decision to allow access belongs to him as the user.